Marcus inherited a large component library with almost no write-ups and one month to improve it. He is torn between polishing perfect pages for the ten most-used elements and writing rougher pages for most of the library, and he isn't sure where to begin.

The design-system skill in Anthropic's Design plugin offers three tips that apply. First, start with an audit, to know where you are before deciding where to go; the command is `/design-system audit`. Second, document as you build, because it is easier to document a component while designing it. Third, prioritize coverage over perfection, since "80% of components documented beats 100% of 10 components."

For Marcus, that means running the audit first, choosing broad coverage over ten polished pages, and writing up any new component while it is being designed.